**Q: What's the syllabus for AI Fluency for Builders? I want to see how the lessons break down before I block out time.**

The Claude Academy course AI Fluency for Builders is organized into six modules, in this order:

1. Introduction and AI Fluency framework (2 lessons)
2. How AI works (1 lesson)
3. The 4D framework for builders (2 lessons)
4. Discernment for builders (2 lessons)
5. Tying it all together (1 lesson)
6. Wrapping up (2 lessons)

"4D" refers to the four competencies the course teaches: Delegation, Description, Discernment and Diligence. The third module puts Delegation and Description to work, the fourth covers Discernment, and the fifth returns to Diligence. The whole course takes about 3 hours.